# Troubleshooting: an advisor is configured in Claude Code but is never called

**Symptom.** You set an advisor, the second model that Claude consults during a task, and no `Advising` line appears in the transcript. Claude decides when to consult, so first ask for it with `consult the advisor before you continue`. The advisor is also deprecated: after it turns off in January 2027, it needs `CLAUDE_CODE_ENABLE_DEPRECATED_ADVISOR` set to `1` on Claude Code v2.1.353 or later. Beyond that, check these causes.

**The advisor ranks below the main model.** Claude Code validates the pairing before it sends a request and leaves a lower-ranked advisor off the main model's requests. Both the `/advisor` output and a notification report this. You may still see subagents use that advisor, since they inherit it and run the pairing check against their own model.

**A model is unrecognized.** If Claude Code doesn't recognize the main model or the advisor model, it attaches no advisor.

**The API refused the pairing.** The API repeats the validation. When it rejects an advisor that Claude Code attached, Claude Code sends the request again without it. You see no error and get no advisor calls. To recover, pick a different advisor and then reset the context:

```
/advisor opus
/compact
```

The new choice applies after `/compact` or `/clear` and in new sessions.

**Fable is waiting for consent.** On some plans, Fable usage bills to usage credits and the account must consent first. Until then, a saved `advisorModel` of Fable results in requests without the advisor. Typing `/advisor fable` or choosing Fable in the picker saves nothing, and the picker directs you to `/model fable`.